Falling back to standard speed is an alternative to waiting for Claude fast mode capacity. On the Claude API it has two parts. The first request sets `speed: "fast"` with `max_retries` at `0`, so automatic retries are skipped and a rate limit error surfaces immediately. The code then catches that error and sends the request again without the `speed` setting. In Python:

```python
client = anthropic.Anthropic()
params = {
    "model": "claude-opus-5-5",
    "max_tokens": 1024,
    "messages": [{"role": "user", "content": "Hello"}],
}

try:
    message = client.with_options(max_retries=0).messages.create(speed="fast", **params)
except anthropic.RateLimitError:
    message = client.messages.create(**params)
```